A history teacher noticed that students who used Claude once and left rarely challenged what it said, while those who chatted longer came back with objections. He wanted evidence beyond his own classroom.

Anthropic's AI Fluency Index (February 2026) found the same pattern in Claude.ai conversations. It compared chats with iteration and refinement, meaning the user builds on earlier exchanges instead of accepting the first answer, against chats without it. The link to fluency was especially pronounced for evaluating Claude's outputs. Users questioned Claude's reasoning in 17.9% of iterative conversations versus 3.2% of the others, making it 5.6x more likely. They identified missing context in 22.8% versus 5.7%, or 4x more likely. The teacher could ask students to follow up at least once on Claude's reasoning and on what it may not know, while presenting the numbers as a correlation.